**Busy workspace or new workspace: the lasting Access Transparency gap**

*We're about to offer Enterprise Frontier Safeguards, and our production workspace already serves customers. As far as access records go, is there a downside to enabling EFS in place?*

There is one. Turning on Enterprise Frontier Safeguards (EFS) also turns on Access Transparency, the Compliance API record of access to your data by Anthropic personnel. In a workspace that already carries traffic, requests sent soon after it turns on can stay uncovered for as long as they're kept.

Moving that traffic to a new workspace avoids this lasting gap. Recording in the new workspace can still start up to 2 hours after Access Transparency turns on. These rules cover Claude Platform, Claude Platform on AWS, and Claude Models on Google Cloud (Anthropic managed).